`data-processing-document` records the parameters behind processed results in the Allotrope Simple Model (ASM). The field classification guide of the instrument-data-to-allotrope skill, in the Bio-Research plugin, shows an example with four fields: a cell type processing method, a dilution factor whose unit is "(unitless)", and minimum and maximum cell diameter settings in µm.

```json
{
  "cell-type-processing-method": "trypan blue exclusion",
  "cell-density-dilution-factor": {"value": 2, "unit": "(unitless)"},
  "minimum-cell-diameter-setting": {"value": 5, "unit": "µm"},
  "maximum-cell-diameter-setting": {"value": 50, "unit": "µm"}
}
```